scVI and scANVI are models that learn a shared latent space for single-cell data, one in which batch effects are removed while biological variation is preserved. That description comes from the scRNA-seq integration reference in the scvi-tools skill of Anthropic's bio-research plugin. The same reference says that single-cell datasets often have batch effects and lists four origins: different donors or patients, different experimental batches, different technologies (its example is 10x v2 vs v3), and different studies.